`prompts/05-survey-build.md` is the Step 4 prompt in Anthropic's Claude Code Migration Kit, found in the GitHub repository anthropics/code-migration-kit-with-claude-code. It is used after the translation queue is empty. Its prerequisite is that the Step 3 queue stands at zero, as shown by this check:

```
queue_runner.mjs status
```

The prompt also carries a skip condition. If Step 4 dissolved into Step 3, as the kit's README describes, the prompt should be skipped entirely, because the "cheap referee" already ran in-loop.